**Working sessions for untagged messages in Claude Tag**

A working session is what Claude Tag starts in a message's thread when the message needs investigation, tools, or a longer exchange. For an untagged channel message under the default **Respond automatically** option, there is an extra condition: Claude starts the session only when someone in the channel has told it to pick up that kind of work. Without such an instruction, an untagged message does not lead to a working session under this option.